**Q: We have both Xero and QuickBooks connected. I figured the forecast would add the two together for a complete picture. Isn't that how it works?**

No. The cash-flow-snapshot skill in Anthropic's small-business plugin says never to sum the same figure across two ledgers. Its rule for two connected ledgers is "read both, total from one."

Claude is told to ask you which ledger is the source of record, meaning the one whose totals count, and to name that ledger in the output. Every total comes from it: the opening balance, accounts receivable (AR) and accounts payable (AP). The other ledger is read only for detail that it uniquely holds. If you name QuickBooks, all three totals come from QuickBooks.